`mount_path` sets where a GitHub repository is mounted in the sandbox of a Claude Managed Agents (beta) session. Java and PHP spell it `mountPath`, while C# and Go use `MountPath`. The `github_repository` resource doesn't require it, and leaving it out gives the default `/workspace/<repo-name>`. This Python resource entry, written for the `resources` list of `client.beta.sessions.create`, omits the field and so mounts at `/workspace/repo`:

```python
{
    "type": "github_repository",
    "url": "https://github.com/org/repo",
    "authorization_token": "ghp_your_github_token",
}
```